**I'm sketching a parser for Managed Agents sessions on Amazon Bedrock. Which top-level keys should I expect when I retrieve one?**

The example 200 response of the beta Get Session (Amazon Bedrock) endpoint, `GET /anthropic/v1/sessions/{session_id}`, shows nineteen top-level fields:

- Identity and labels: `id` (such as `sesn_011CZkZAtmR3yMPDzynEDxu7`), `type`, `title`, `metadata`, `resource_arn`
- State and times: `status` (`idle` in the example), `created_at`, `updated_at`, `archived_at`
- Setup: `agent`, `environment_id`, `resources`, `working_directory` (such as `/mnt/workspace`)
- Identities: `created_by`, `execution_identity`
- Accounting and results: `budget`, `stats`, `usage`, `outcome_evaluations`

Have your parser tolerate nulls, because `archived_at`, `budget` and `resource_arn` are all `null` in that example. The grouping here is only for readability; in the JSON these fields all sit at the same level.